**Test plan for a hand-written async tool loop**

This plan covers an inventory-sync agent that uses async tools on the Claude Messages API. An async call can stay running across turns, and Claude calls the wait tool to wait for it. The SDK tool runner is not available with async tools, so the agent calls the Messages API directly. The loop is therefore our own code and needs these tests.

**Test 1: valid JSON while a sync is still running.**
The agent uses structured outputs, which are supported, but Claude can end its turn before a call finishes. A schema-conforming response may be an interim one. Our schema has a field that we named `work_finished`, and the Python loop also tracks its own running calls:

```python
def is_final(answer, running_calls):
    return answer["work_finished"] and not running_calls
```

Either safeguard is an accepted approach; we use both. Expected: an interim response is never stored as the final answer.

**Test 2: forced tool use selects the wait tool.**
Forcing tool use works wherever the model and the thinking setting allow it, and a forced choice can land on the wait tool. Expected: the loop handles a wait call on a forced turn and doesn't assume that an inventory tool was chosen.

**Test 3: a sync outlasts the prompt cache.**
A wait that runs past the cache's lifetime loses the cache. Expected: before expiry, the loop sends the previous request again, meaning the one that Claude answered with the wait call, with `max_tokens: 0`. Because certain requests can't use `max_tokens: 0`, the test also confirms that the production request is eligible.